Pacific Community Ventures (PCV) leaders named two next steps when they spoke with Anthropic in June 2026. Chief Data Officer Sachi Shenoy said she would love to build an internal knowledge base with Claude, so that everyone at PCV can self-serve when they need a historical data point or a stat for a report. CEO and President Bulbul Gupta said the bigger goal is a national financial model designed for underserved entrepreneurs and communities, built from the data of community development financial institutions (CDFIs) across the country.